`claude.googleapis.com` has to be enabled on the Google Cloud project, and it is one of the first things to check when Claude Models on Google Cloud (Anthropic managed) returns a 403, because that status can come from Google. The other check is the caller's IAM role, which should be `roles/claude.user` or `roles/claude.admin`. Organization-level routes, whose paths start with `/v1/organizations/`, accept only `roles/claude.admin`. If service and role are both in order, the Claude API's general causes of 403 Forbidden are the next place to look.